**Q: My chat was compacted once and has grown long again. Can I summarize a second time, and do I keep both summaries?**

You can compact again, and you keep only the newest block. With on-demand compaction on the Claude API (beta), send the `compaction` parameter again on the conversation that already starts with a block. The new block summarizes the old summary and everything after it. Later requests must carry exactly one `compaction` block, so the old one is discarded.

In the Python SDK, with `history` starting at the earlier block:

```python
summary = client.beta.messages.create(
    model="claude-opus-5-6",
    max_tokens=16000,
    betas=["compact-2026-09-04"],
    messages=history,
    compaction={"type": "summarize"},
)
if summary.stop_reason == "compaction":
    history = [{"role": "assistant", "content": summary.content}]
```

Include your system prompt and tools if the conversation uses them.